`computer_toolset_20260801` and `browser_toolset_20260801`, the client toolsets for computer use and browser use, are tools of the Messages API. A client toolset is one `tools` entry that declares several Anthropic-defined member tools. These toolsets are not currently offered as agent tools in Claude Managed Agents. That product supplies its own built-in agent toolset, along with MCP toolsets and custom tools.